Counting rows in the trace of a sailing-trip advisor, a developer finds three model calls but only two requests from his app, and suspects a logging bug.

The numbers are normal for an OpenTelemetry trace of the Messages tool runner, the Anthropic SDK helper that runs your tools and sends results back to Claude. A single `anthropic.messages.create` server span (the API's record of one request) can hold several `anthropic.model_request` spans. When the Claude API runs a tool itself, that tool's span, such as `anthropic.tool_use web_search`, sits between two model requests inside the same request.

Custom tools split the work differently. Once a model request asks to use `get_weather`, the request ends. The tool runner runs the tool, shown as `anthropic.custom_tool_use get_weather`, and sends a new request with the tool result. Two model requests around the search plus one for the final answer make three.